Before Python or TypeScript code can create the beta SDK client for Claude Models on Google Cloud (Anthropic managed), `AnthropicGoogleCloud`, the package that contains it must be installed. TypeScript projects add `@anthropic-ai/google-cloud-sdk`:

```bash
npm install @anthropic-ai/google-cloud-sdk
```

Python projects install `anthropic` with `google_cloud` in square brackets, keeping the quotation marks as shown:

```bash
pip install -U "anthropic[google_cloud]"
```